For analytics on Instagram, Facebook, TikTok, YouTube, LinkedIn and X inside Claude, the Claude marketplace has a plugin that spans all six networks. Its name is Socialinsider. The marketplace entry describes it as "Social media analytics for Instagram, Facebook, TikTok, YouTube, LinkedIn and X," and the data comes from the Socialinsider account that the user holds.